Amateur radio operators use a club tool that has Claude read a plain-text propagation bulletin. The maintainer wants to count the bulletin's lines, but reading the block's top-level `content` gives an object where a string was expected.

Web fetch on the Claude API wraps page text in several layers. A plain-text page arrives like this:

```json
{
  "type": "web_fetch_tool_result",
  "tool_use_id": "srvtoolu_01HxbWnMRmbWyMfUtJKC45rA",
  "content": {
    "type": "web_fetch_result",
    "url": "https://example.com/bulletin",
    "content": {
      "type": "document",
      "source": {
        "type": "text",
        "media_type": "text/plain",
        "data": "Solar flux is rising this week..."
      }
    }
  }
}
```

The outer `content` is a `web_fetch_result` holding the `url`. Its inner `content` is a `document`, and the text is in that document's `source`, under `data`. From the block, the path runs `content`, `content`, `source`, `data`. The `tool_use_id` identifies the `server_tool_use` call that requested the page.